`--debug-dir <path>` is a flag of the Claude Code self-hosted orchestrator, the optional process that starts runners as sessions queue. When set, it writes debug files for each spawn request to disk. It is unset by default, is meant for debugging only, and shouldn't be set in production. Self-hosted environments are in public beta on Team and Enterprise plans.

```bash
claude self-hosted-runner orchestrator --hooks-dir ./hooks --debug-dir ./spawn-debug
```